Suppose an application creates the SDK client for Claude Models on Google Cloud (Anthropic managed) with both a Google credentials object and a token provider, meaning a function or token source that returns an access token. The token provider wins. With only the credentials object, that object is used, and with neither, the client falls back to Application Default Credentials (ADC). This first-found ordering is the client's credential precedence.